**Fingerprint MCP Server**

The Fingerprint MCP Server is the connector that appears under the name Fingerprint in the Claude marketplace. It links Claude directly to Fingerprint's device intelligence platform, and its stated purpose is fraud prevention. Once it is added to Claude, a user can query identification events and manage a Fingerprint workspace in order to detect bots, account takeovers and suspicious activity.